Three rounds of corrections later, Samuel finally has an account review that reflects how his company judges risk. He works renewals for a manufacturing software vendor and dreads repeating the same feedback next week.

In Claude Cowork, a plugin skill such as /pipeline-review from the Sales plugin is only a starting point. Samuel can customize it with his own practices and expertise, or save what he has just done as a skill of his own. In the same task, he types:

```
Make what we've done in this task so far into a skill, or edit the /pipeline-review skill with my feedback.
```

It takes a few minutes of conversation with Cowork. From then on the skill runs with Samuel's standards, whether he chose a new skill or an edited /pipeline-review.